**When an interrupt ends pending work**

Before interrupting a Claude Managed Agents session to change its tools or MCP servers, consider whether the agent is waiting on unfinished work, because the interrupt ends that work. Such a session may report `running` although the agent is doing nothing but waiting. This pattern occurs in sessions that have async tools. Managed Agents is in beta under the header `managed-agents-2026-04-01`.